**Did setup interrupt something? The question after a passing run**

One question decides the next move after setup passes on a Claude Enterprise MCP tunnel: was an install or procedure cut short by it? A yes means completing that unfinished work. A no means looking at whether the tunnel's install should move to a certificate authority (CA) that setup added, which is handled by the procedure named "Switch to a CA that setup added".